**Validating and troubleshooting `.circleci/config.yml`**

A developer who needs to validate a `.circleci/config.yml` setup, or troubleshoot one that is causing problems, can get assistance in a conversation with Claude. The Claude marketplace listing for CircleCI calls this role a "config helper." It is filled by the CircleCI MCP Server, a remote server hosted by CircleCI, and `validate_config` appears among that server's tools.